The header of the aia-generation skill's default AI impact assessment template starts with a work-product header that differs by the user's role. Beneath the title, it records the preparer, date, status, system owner, AI governance reviewer, governance tier and track:

```markdown
**Prepared by:** [name] | **Date:** [date] | **Status:** DRAFT / APPROVED
**System owner:** [name] | **AI governance reviewer:** [name]
**Governance tier:** [Standard / Elevated / High]
**Track:** [Fast track / Full assessment]
```

The skill is part of the ai-governance-legal plugin in the anthropics/claude-for-legal repository.